The design-decisions artifact is a midput (half-finished work between input and output) from the Claude Code team, described by Kevin Martin on December 16, 2026. Before building something with many open design choices, an engineer asked Claude to put every decision on one artifact, each with a description, a diagram, an example, and Claude's recommendation with supporting evidence. The next morning the engineer submitted their picks, overruling Claude on a couple, and Claude started building in the repo. The engineer had Claude save the format as a skill to rerun later.